**Planning a Text Completions port: which model do I put in the new Messages call?**

The old Python code calls `client.completions.create()` with `claude-2.1`. I assumed upgrading `anthropic` to 1.x would make that model work again.

**Answer:** It won't. Retired models such as `claude-2.x` and `claude-instant-*` return a 404 whichever SDK version you run. When porting to Messages, keep the pinned model if it is still served. Yours is retired, so switch to `claude-opus-5-6` to get the code running:

```python
message = client.messages.create(
    model="claude-opus-5-6",
    max_tokens=256,
    messages=[{"role": "user", "content": "Why is the sky blue?"}],
)
print("".join(block.text for block in message.content if block.type == "text"))
```

Flag the model change clearly for your team. The prompt was written in the completions era for a different model, so it needs validating against `claude-opus-5-6`.